A fresh browser authorization for the Sentry triage Managed Agents quickstart is triggered by leaving the vault with no active credential for the MCP URL and then running setup again. The vault ID comes from `claude-lock.json`, where it sits under `./vaults/sentry-triage.yaml`. With that ID, `ant beta:vaults:credentials list --vault-id <vault-id>` reveals the credential ID, and `ant beta:vaults:credentials archive --vault-id <vault-id> --credential-id <credential-id>` archives the old credential. The script to re-run afterwards is `./agents/setup.sh`.